PitchBook Premium is a listing in the Claude marketplace, found at claude.com/marketplace/plugins/pitchbook. It brings PitchBook's private capital market intelligence into Claude, and its tagline reads "PitchBook data, embedded in the way you work." The description of that intelligence as industry-leading is PitchBook's own. An "Add to Claude" link appears on the listing page, above the list of tools.